`baton-inventory` is one of the skills in Baton, a Claude Code plugin in which every task is a folder with a logbook. The skill maps the work already on a machine into Baton task folders, categorising it and reconstructing the logbooks. It is meant to be used once, right after installing Baton, or when someone asks to find where past work lives.